**Keeping `Write` away from raw documents**

No agent that can write ever sees a raw document in Anthropic's anthropics/claude-for-legal cookbooks. Final output comes from the single tier holding `Write`, which is named the writers. Routing is left to an agent with neither Write nor raw-document access, the orchestrator. Between document reading and final output sits a tier that receives the readers' structured JSON, applies the rules in the user's configuration, and verifies through MCP read access without being able to write; these workers are the analyzers.